The operations lead at a call center has a month of recorded calls in cloud storage and wants them transcribed together in one batch job. His question is how to tell the job where the audio lives and where the finished text should go.

Two variables cover this in the scribe skill of the partner-built Zoom plugin, found in Anthropic's knowledge-work-plugins GitHub repository. `S3_INPUT_URI` is the input prefix or file URI, so it can point at a path prefix or at a single file. `S3_OUTPUT_URI` is the destination for the output transcripts. The skill's environment-variable reference marks both as "Usually" required for batch work.

He will not look these values up in a Zoom portal. They come from his own cloud storage path design. He decides where the recordings sit and where transcripts belong, then puts those two locations into the variables.